To fetch a Zoom meeting's details and then receive client-side events from inside that meeting, the partner-built Zoom plugin in anthropics/knowledge-work-plugins on GitHub uses the `zoom-rest-api` skill followed by the `zoom-meeting-sdk` skill. Its guide "Retrieve Meeting Details and Subscribe to Events" numbers this skill chain Pattern 3 and gives it the title "REST API + Meeting SDK Events (Client-Side In-Meeting)".